**Enterprise custom roles: cloud sessions and Remote Control permissions**

Enterprise custom roles gained permissions for Claude Code cloud sessions and for Remote Control in Claude Code 2.1.310, so Owners can control access to each by role. The release also changed the admin settings. Turning on Cloud sessions or Remote Control there asks for confirmation and lists the custom roles that have that permission.